**Forecasting spend before a big discovery job**

*We have 8,000 documents to summarize with Claude Opus 5.6 and finance wants a forecast. What's a sound method?*

Sample first, then scale:

1. Summarize a few of your own documents through the Claude API.
2. For each response, multiply its input and output token counts by the model's rates on Anthropic's Pricing page. Claude Opus 5.6 costs $4.00 USD per million input tokens and $20.00 USD per million output tokens.
3. Average the cost across those responses.
4. Multiply the average by your document count, 8,000 in your case.

Sampling is needed because output length is not fixed. It varies with the document and even between runs, so a published estimate based on someone else's agreement might differ from what you pay.